**`ports`: range, defaults and `null` in Claude Tag**

`ports` (`Ports` in C# and Go) holds numbers from 1 to 65,535 in the `match` object of a Claude Tag domain entry, which is an allow or block entry in a Bundle. Omitted from a new allow entry, it becomes `443`. Omitted from a new block entry, it covers every port. Setting it to `null` means every port, but only a block entry can do that, as an allow entry's ports must be a list. The Claude Tag API is a beta for Claude Enterprise organizations only.

```json
{"match": {"hosts": ["example.com"], "ports": null}, "action": {"type": "block"}}
```